**Q: I assumed the Claude with Amazon Bedrock course on Claude Academy was lessons only, with nothing to test you and nothing to show at the end. Is that right?**

No, it includes both. The "Claude with Amazon Bedrock" course on Claude Academy has 8 quizzes in total, and one of them is the final assessment quiz at the end of the course. Others close individual modules: there are quizzes on working with the API, prompt evaluations, prompt engineering, tool use, Retrieval Augmented Generation, features of Claude and Model Context Protocol. The Retrieval Augmented Generation quiz, for example, is quiz 5 of 8 and is listed at 4 minutes. The course also offers a completion badge.